**Experienced Kubernetes user:** I never touched memory settings in either release of self-hosted Claude Managed Agents. Does the old server values file really need an edit before a redeploy?

**Answer:** It does, because the defaults differ. The old server chart has a 4 GiB memory limit, and under it a session that has a thread larger than 512 MiB ends permanently. Before you redeploy, set `server.resources.limits.memory` in the old server values file to the limit that you run now. Since you never changed it, that is `6Gi`:

```yaml
server:
  resources:
    limits:
      memory: 6Gi
```

Operators who did change the limit use their own current value in place of `6Gi`.